To stand up a replacement for an MCP tunnel with the banner "This is a beta tunnel" in Claude Enterprise, leave the existing install and its chart untouched and build beside it. Editing the old chart is dangerous: under Argo CD or `helm template`, chart 3 can replace the old install unopposed. Work through the Helm setup or the Docker Compose setup as far as the test tool call, inclusive, from a directory that holds only the new files. The name for this side-by-side install is `mcp-tunnel-3`.